Grab's Merchant AI Assistant is a business-advice tool that Grab built with Claude for its merchant partners. Anthropic's Claude Platform customer case study describes Grab as Southeast Asia's leading super-app and says the company uses Claude to democratize business consulting for millions of these partners. The Assistant serves businesses and everyday entrepreneurs alike, and it offers them a kind of expert guidance that was traditionally available only to large enterprises.